Adding the wait tool, a running result, or a late result to a Claude Messages API request makes it a request that uses async tools, and from then on any advisor model must support them too. A developer can choose a supporting advisor model or drop the advisor tool. Neither change is risk-free: both can fail the prefix check if `messages` have thinking blocks, and dropping the tool comes with conditions of its own. An unsupported advisor returns the 400 error `cannot be used as an advisor in a request that uses async tools`.